`accessed_at` and `accessor_department` are two optional fields of the `AnthropicAccess` activity (type `anthropic_access`), which the Claude API's Compliance API returns from `GET /v1/compliance/activities`. That activity records an Anthropic employee accessing customer data under a permitted access reason. `accessed_at` is a string in date-time format that states when the data was accessed. `accessor_department` is a string holding the team or department of the employee who did the accessing. Either field can be missing or null, so a client should handle records that lack them.